**What should I have on hand before pressing Add key for our Cloud KMS key in Claude? I'd rather not hunt for values midway.**

Registering a customer-managed encryption key (CMEK) takes the same inputs on Claude Platform and Claude Enterprise: a **Display name**, the provider **Google Cloud KMS** (on Claude Platform, select it only if the dialog box asks), and the key's full resource name for the **Key resource name** field:

```text
projects/<your-project-id>/locations/<region>/keyRings/<your-keyring-name>/cryptoKeys/<your-key-name>
```

The dialog box also displays an **Organization label**. Compare it with the labels on your key before clicking **Add**. Take extra care on Claude Enterprise, where adding the key can't be undone: it can't be removed from the organization or replaced later.